**Q: If an MCP server annotates a tool as read-only, my client can take that at face value, right?**

Not unless the server is one you trust. In the Model Context Protocol (MCP) specification version 2026-07-28, `annotations` are optional properties in a tool definition that describe how the tool behaves. For trust & safety and security, clients MUST consider them untrusted unless they come from trusted servers.

This matters in practice for retries. If a `tools/call` response gets lost, the tool may already have run, and calling it again can repeat its effects. The `readOnlyHint` and `idempotentHint` annotations can help a client decide whether retrying is safe, but only for tools from trusted servers.